Two approvals appear when someone creates an app account and connects it to Claude in one pass. Clicking "Authorize" after reviewing the request identifies them to the app. Later, once any sign-up steps are done, the app's permission page lets Claude work inside the new account. The path begins with "Connect" or "Connect to Claude," followed by "Continue with Claude." It's in beta, available on the web and in Claude Desktop, and unavailable in Claude Mobile and on Enterprise plans. Apps supporting it are marked "No account needed" in the list of apps to connect or in Claude's chat suggestions.